Streaming a schema-bound Claude API request adds two ways for a refusal to be final when a model later than Claude 5.5 is the requested model or a fallback model. In the first, text has already gone out on the stream and the request specifies a JSON output format. In the second, the refusal interrupts a tool call made under strict tool use. These two conditions are specific to streams, and they limit the server-side fallback beta, which otherwise hands refused requests to another model.